**Q: If I get pulled into class halfway through the legal-clinic setup interview, I can stop and resume later without losing my answers, can't I?**

You can. Say "pause" or "stop" during the cold-start interview of the legal-clinic plugin (Anthropic's claude-for-legal repository), and the skill has Claude save a partial configuration to `~/.claude/plugins/config/claude-for-legal/legal-clinic/CLAUDE.md`. This comment goes at the top:

```
<!-- SETUP PAUSED AT: [section name] — run /legal-clinic:cold-start-interview to resume -->
```

Unanswered fields get `[PENDING]` markers, which are distinct from `[PLACEHOLDER]` markers. When the supervising attorney runs `/legal-clinic:cold-start-interview` again, Claude is to say where setup paused and offer to pick up there or start over. Questions that were already answered are not to be asked again.